**`--runs <n>` in `claude plugin eval`**

`--runs <n>` tells Claude Code's `claude plugin eval` command how many times to run each test case in each arm. An arm is one configuration of a case: with the plugin loaded, or the no-plugin baseline. When the option is absent, the command uses the `runs` value set in each case, and a case with no such value runs 3 times. Every run is a real model call counted against your plan's usage or API bill. Plugin evals need Claude Code v2.1.269 or later.